A macOS user who prefers Homebrew has an alternative to the recommended .NET tool route when setting up C# code intelligence and diagnostics for Claude Code. One command installs the language server:

```bash
brew install csharp-ls
```

The server that it installs, csharp-ls, is the one used by csharp-lsp, the C# plugin in Anthropic's claude-plugins-official repository, whose README lists this option under "Via Homebrew (macOS)".